**Q: What actually comes with the Basic Docs plugin for Claude, and what does it connect to?**

A: The Claude marketplace listing for Basic Docs shows one connection and six named components. The connection is called Basicdocs, and it connects to `mcp.basicdocs.app`. The six components are:

- `basicdocs-digital-nomad-visa`, for a remote worker's digital nomad visa
- `basicdocs-documents`, for invoices, résumés and similar documents
- `basicdocs-forms`, for government forms filled out from the chat
- `basicdocs-freelancer-us`, for IRS forms for freelancers or contractors paid by US clients
- `basicdocs-merge-pdf`, for joining PDFs
- `basicdocs-moving`, for the first steps after moving to a country or a city